**Getting a length limit error in Claude on my university account. What does it mean?**

Your prompt has exceeded Claude's available context window, which is the amount of text Claude can work with at once. Claude for Education includes an enhanced context window that handles hundreds of pages, but it can still be exceeded. There are two fixes. You can shorten your prompt or your attachments, for example by attaching fewer or smaller files, or you can start a new conversation. This error is separate from the warning about remaining messages, which concerns your usage limit.